**Can I just take any value for Expires now and adjust it once we know how long the project will run?**

No, decide before you create the key. In the Claude Console's **Create key** dialog, **Expires** determines how long a Developer API key lasts, and the value is fixed from the moment the key exists. You can't lengthen or shorten it afterward. A Developer API key is the secret that lets your code call the Claude API, so match its lifetime to how long that code needs access. If the project timeline turns out different from your guess, getting a different lifetime means creating a new key with the **Expires** value you want.